A video-editing copilot exposes every filter, transition and export action as a tool. A request such as "mute the intro" needs one or two of them, yet the input bill covers descriptions of the whole catalog.

Tool search on Claude Platform is meant for requests that carry many tool definitions: toolsets are deferred instead of all being paid for up front. Anthropic measured a 45% saving with 500 tool definitions attached, and 20% from deferring the toolset of a GitHub MCP server. Latency was neutral.

Quality is unaffected for tools the task never needs, and measured accuracy with tool search fell in the same range as without it. The developer should enable it after prompt caching and basic input trimming, which come earlier in the order of levers, and compare cost per task on real editing requests.